`WebSearchTool20260318` is the web search tool variant with dynamic filtering in the Claude API Java SDK. It is found in `com.anthropic.models.messages` and is meant for Claude 4.6 and later models, with Fable and Mythos included. A different class, `WebSearchTool20250305`, is the one to use for older models, for Vertex, or for Foundry deployments hosted on Azure. Web search is non-beta, so requests go through `client.messages()`.